`ANTHROPIC_FOUNDRY_RESOURCE` tells Claude Code which Microsoft Foundry resource to use, and it accepts the resource name alone. A correct value looks like this:

```bash
export ANTHROPIC_FOUNDRY_RESOURCE=my-resource
```

If the variable holds a URL or a host name instead, Claude Code refuses it when you send a message. A full base URL belongs in a different variable, `ANTHROPIC_FOUNDRY_BASE_URL`.